The `name` of a published Claude Code plugin should never change. Each user's install is recorded under the name it had at install time, so a rename makes existing users lose the plugin, unless a `renames` entry in the marketplace file migrates them. Users install, enable, and configure a plugin by `name@marketplace`, as in `deploy-helper@your-marketplace`. An author who only wants different wording shown to users should edit `displayName` in `plugin.json`.